Because a raw YUV capture from the Zoom Video SDK has no header, FFmpeg needs its dimensions, pixel layout, container status and frame rate stated on the command line. The partner-built Zoom plugin in anthropics/knowledge-work-plugins maps each need to a flag. Width and height go in `-video_size WxH`, and the plugin warns that these have to match the actual frames. The planar I420/YUV420 layout is `-pixel_format yuv420p`, the absence of a container is `-f rawvideo`, and an assumed rate of 30 frames per second is `-framerate 30`.